The free Claude plan comes with a session-based usage limit, which resets every five hours. The number of messages a user can send under this plan is not fixed, because it varies based on demand. Anthropic may also impose other types of usage limits in order to ensure fair access for all users.